"I blocked that host for the whole workspace, so why does the design channel still get through?" asks Mei, who runs IT for an architecture firm.

The likely answer lies in how Claude Tag's beta organization API treats blocks. A Bundle is a set of grants attached to a Slack channel or a Slack workspace, and a Bundle Domain is its rule allowing or blocking a host. A Bundle attached closer to the channel can override a block. Mei's block sits in a Bundle attached to the workspace, so a Bundle attached directly to the design channel can override it.

To check, she can see where a Bundle is attached and which hosts it allows or blocks:

```
GET /v1/organizations/claude_tag/bundles/{bundle_id}/targets
GET /v1/organizations/claude_tag/bundles/{bundle_id}/domains
```

A block in one Bundle is therefore not final for every channel it reaches.